**Q: Provisional mode in vendor-ai-review: which assumptions, and how is the output marked?**

Provisional mode is what the vendor-ai-review skill of the ai-governance-legal plugin (anthropics/claude-for-legal) uses when the practice profile is unconfigured and the user says "provisional". The review runs normally on four generic defaults: middle risk appetite, lawyer role, US jurisdiction and no playbook. With no configured positions to match, Claude is told to flag all common vendor-AI risks from first principles. The reviewer note and every finding block carry the tag `[PROVISIONAL]`. At the end, the output says it was a generic run against default assumptions and recommends `/ai-governance-legal:cold-start-interview` for output calibrated to the user's vendor governance positions, jurisdiction and risk appetite.